**Anthropic SDK install commands for tracing: Python, TypeScript, C# and Go**

Each of the following commands installs or upgrades the Anthropic SDK, the first action when setting up OpenTelemetry tracing of Claude requests:

| Language | Command |
|---|---|
| Python | `pip install --upgrade anthropic` |
| TypeScript | `npm install @anthropic-ai/sdk@latest` |
| C# | `dotnet add package Anthropic` |
| Go | `go get github.com/anthropics/anthropic-sdk-go/v2@latest` |

The TypeScript and Go commands request the newest release with `@latest`, and the Python command uses the `--upgrade` flag.